A general counsel at a furniture retailer is setting up an assistant to help review her company's use of AI. She wonders how it will know that no separate ethics team exists and that purchasing, not legal, handles the AI suppliers.

It asks her. The ai-governance-legal plugin in Anthropic's claude-for-legal repository begins with a setup skill called cold-start-interview, whose purpose is to learn how this particular team works. Part 4, "Governance and escalation," takes about 2 minutes and tells Claude to ask three things about the team. First, how many people work on AI governance, and whether a dedicated AI ethics or responsible AI function exists or the work sits in legal, privacy or security. Second, who owns the relationship with AI vendors: legal, procurement or IT. Third, whether a CISO, CPO or equivalent owns AI risk. She starts it with:

```
/ai-governance-legal:cold-start-interview
```